Receive mode of the `cease-desist` skill, run as `/ip-legal:cease-desist --receive` in the `ip-legal` plugin of `anthropics/claude-for-legal`, handles a cease-and-desist letter sent to the user. The skill tells Claude to ask for the incoming letter, either as a file path or as pasted text. Claude then assesses the letter, identifies exposure, presents options and writes a triage memo, and it routes the case to matter creation if that is warranted.